`Create releases` is the GitHub action, defined in `create-releases.yml`, that handles manual releases from the anthropic-sdk-typescript repository, home of the Anthropic SDK for TypeScript. It is run manually with the path of the package to publish, for example `.` or `packages/vertex-sdk`. Using it requires an organization or repository secret to be set up.